Marta runs IT for a design agency that has used Claude in Slack for some time. Her change plan for the newer team version begins with "remove the old app, install the new one," and she has been searching Slack for a second app to add.

That step can come off the plan. The earlier Claude in Slack and Claude Tag, its replacement, are two versions of one `@Claude` Slack app, which leaves nothing to uninstall. The existing app and handle remain, and no data migrates. Marta pairs the workspace from `claude.ai/admin-settings/claude-tag`, and channels then answer with the New version by default. One case needs app-side action: if her install predates a permission Claude now uses, `@Claude connect` reports it during pairing, and a Slack admin clicks the install link in the reply and approves the consent screen, which installs over the existing app.